The `user_preferences` endpoint of Anthropic's Compliance API, titled "List organization members' personal preferences", lists the personal preferences of an organization's members. It is a GET operation nested under one organization, which the `{org_uuid}` path parameter identifies. Anthropic marks this endpoint as being in beta.

```http
GET /v1/compliance/organizations/{org_uuid}/user_preferences
```